In Chat and Cowork unified, a skill can be used in chat conversations or in Cowork sessions, and the Claude organization Analytics API keeps the two apart for each day. Cowork session use goes under `sessions`, whereas conversation use goes under `chat`. The object that holds both parts for one skill on one day is `AnalyticsSkillChatCoworkUnifiedMetrics`.